Wanting to be helpful, a developer adds code to the `ant` CLI that tidies a user's request before sending it. It fills in a missing value, rejects inputs that the Claude API would refuse anyway, and stops with an error when a reply contains a kind of item it has never seen.

Under `REVIEW.md` in anthropics/anthropic-cli, a reviewer reports each of these as Important, alongside functional bugs. The file names three separate issues:

- a client-side copy of validation that the API does;
- code that validates, reorders, defaults or drops part of a request the caller built;
- code that fails on an enum member, union variant or field that this version does not know.

To pass review, the developer removes the duplicated checks, sends the request as the caller built it, and makes sure an unfamiliar member, variant or field causes no failure.